Priya, a support lead, has a calendar reminder that tells her to paste the same request into Claude each morning to get a ticket report. On busy days she forgets.

Scheduled tasks in Claude replace the reminder. She saves the prompt once, and Claude runs it hourly, daily, weekly, on weekdays, or on demand; weekdays suits her team. The feature is meant for daily reports, weekly digests and recurring data pulls. A scheduled run can use whatever a regular task can, including connected tools, skills (task instructions) and installed plugins (bundles of skills and connectors).

One limit affects her setup. Files on her own computer are reachable only while the Claude desktop app is open. If the report reads a spreadsheet saved on her laptop, she needs the desktop app running when the task fires.